**After setup, my `regulatory-legal` answers get saved under `~/.claude/plugins/config`, correct?**

Yes. The `cold-start-interview` skill of the `regulatory-legal` plugin in anthropics/claude-for-legal writes the completed practice profile, which includes your watchlist and materiality threshold, to this path:

```
~/.claude/plugins/config/claude-for-legal/regulatory-legal/CLAUDE.md
```

If the parent directories don't exist yet, the skill tells Claude to create them. The file's layout comes from a separate template at `${CLAUDE_PLUGIN_ROOT}/CLAUDE.md`, which Claude is instructed to use as the scaffold for the sections. That template supplies the structure, while your filled-in profile goes to the config path.